**Retrying an unanswered Claude Code request in under 5 minutes**

Claude Code's first-byte deadline, which aborts a request that gets no response headers, doesn't run on every connection; Google Cloud's Agent Platform and Microsoft Foundry are two where it is absent. To get a retry sooner than 5 minutes on such a connection, give `API_TIMEOUT_MS` a positive number below `300000`. The variable bounds only the header wait, not the streaming that follows. Too low a value backfires: any request whose header wait or non-streaming run exceeds it fails the same way on every retry, so choose a number above the longest of each that you expect.

```bash
export API_TIMEOUT_MS=200000
```